A short user question can still belong to a large Claude API request. Consider an agent that sends a system prompt, several tool definitions, and a `messages` history containing tool results, an image, and a document. Each of those pieces takes up space. Claude's output for the turn takes up space too, extended thinking included. The limit that all of this input and output counts toward is the model's context window.